Reviewing a session on his company's servers, Dmitri notices that Claude has tools for attaching another repository and starting other sessions. He installed nothing like that and wants to know their origin.

They come from Claude Code Remote, an MCP (Model Context Protocol) server that Anthropic's control plane attaches to Claude Code cloud sessions. Dmitri's sessions are cloud sessions too: a self-hosted environment, in public beta on Team and Enterprise plans, runs them on his own infrastructure. Claude uses the Claude Code Remote tools for four kinds of work: creating cloud scheduled tasks, starting and steering other cloud sessions, attaching more repositories, and following pull request activity. If Dmitri doesn't want these abilities, deny rules in his settings turn off the whole server or individual tools.